**Claude in Chrome extension and Claude Desktop's browsing settings**

The Claude in Chrome extension stays on when an administrator sets `browserExternalPageTools` or `disableBrowserExternalNavigation`. Those two managed settings restrict Claude Desktop's own browser, which is the Browser pane in the Code tab and the built-in browser in Cowork and chat. To restrict the extension, use the Claude in Chrome admin controls.